A financial adviser named Lucan has spent an evening drafting a page-long request for a style analysis and hand-picking his five most polished letters as evidence. He still has not sent anything to Claude.

Building a voice profile in Claude Cowork starts with far less. The opening prompt of the "Write in my voice" workflow is one line:

```
Read my sent messages and tell me about my tone and writing style.
```

A short, open ask gets a first read on his voice fast, and he can sharpen it from there. The material matters too: reading what he actually sent, instead of a curated best-of, lets the profile catch his real habits. Lucan gives Claude the messages through connectors or an exported folder of samples, and the resulting profile is saved as his own skill, /my-voice.